**Beta header for Claude MCP tunnel endpoints**

*Archiving a tunnel via the Claude API. Any special header?*

Yes. Every request to the Claude Tunnels API, Archive Tunnel among them, must include this beta header:

```
anthropic-beta: mcp-tunnels-2026-06-22
```

The header name is `anthropic-beta` and the value is `mcp-tunnels-2026-06-22`, typed exactly. With curl, add `-H 'anthropic-beta: mcp-tunnels-2026-06-22'` to your `POST /v1/tunnels/{tunnel_id}/archive` call. The Tunnels API, which works with MCP tunnels, is a research preview that may change without a deprecation period. Keep in mind as well that the archive operation itself is irreversible.